# Design note: keeping Sign in with Claude users in the right account

Our Sign in with Claude integration (a Beta Service) must never sign a user in as somebody else or attach a Claude identity to the wrong account. These rules govern the two places where that is decided.

## At the callback

The callback is the redirect from `auth.claude.com` to our redirect URI. The handler tests `state`, then `iss` (the issuer), then the presence of `error`, always in that sequence. When `state` or `iss` is absent or wrong, it halts and redirects to our error page, so that the one-time code doesn't stay in the address bar.

`state` is a random value that we generate on each click of the sign-in button and keep with the browser session. We considered storing pending sign-ins in a table and fetching the row by the callback's `state`. We rejected that design, because a forwarded link could then sign our user in as someone else. The handler loads the expected value from the requesting browser's own session and compares the two.

## At account linking

Linking means saving the validated ID token's `sub` claim, the person's stable identifier for our OAuth app, on one of our accounts. When a new `sub` arrives and an account already has the same email address, the `email_verified` claim decides the path. It is either `true` or missing from the token.

- With `true`, we use the matching account and ask for no login.
- With the claim missing, the user logs in to the matching account once to prove ownership. An active browser login to it doesn't waive this, and logging in to a different account links nothing.

A logged-in browser is never our sole reason to write a `sub` to an account.